The `type` key inside a `precondition` on `memory_stores.memories.update` has exactly one supported value, `content_sha256`. This applies to memory stores in Claude Managed Agents, a public-beta feature that keeps small text files, called memories, across sessions. The check serves the cycle of reading a memory, modifying it and writing it back: with the precondition attached, the write-back does not clobber a change that a concurrent writer made in between. In the Python SDK the value is a dictionary:

```python
precondition={"type": "content_sha256", "content_sha256": mem.content_sha256}
```